After you finish talking with Claude, what remains in your chat history is a text transcript, stored the same way as a conversation you typed. The audio is deleted once it has been turned into text, unless you decide to share it. Sharing is an option on the Free, Pro, Max and Ultra plans, and shared recordings help Anthropic improve both dictation and spoken conversations. This is the default handling of audio in Claude's voice mode.